A sports-league scheduling tool has ten agents, and its sole maintainer has half an hour before a flight. An automated review just finished, and he needs to decide what to look at first and what to change.

The **Risk detection** page in the console of self-hosted Claude Managed Agents is laid out for that triage. After a risk detection check ends, the page lists one row for each risk and agent, and high-risk rows come first. Starting at the top therefore means starting with the most serious items.

To see the detail, he selects a risk and then one of its sessions. That view gives three things: the finding, the evidence behind it, and a recommended fix. If the page still reads **Check running**, the check has not ended yet, which can take several minutes.